**Cutting off a Claude Code session that is still running**

To end model requests from an open Claude Code session right away, an administrator removes the developer's access to the organization's provider or gateway. The Enterprise Admin Console's sign-in switch can't be relied on for this. A running session may carry on with the connection and its current settings until the developer quits it. What does change is startup: signed-in developers can no longer launch Claude Code, and they're shown the reason, once **Allow sign-in from Claude Code in terminals and IDEs** has been turned off.